**Watching a bucket verification in progress**

While a region is still verifying your customer-owned bucket for Claude on Google Cloud's Agent Platform, you can see what went wrong in the most recently reported attempt. Read the project's data controls through the Claude API (beta) and look at the region's `failed_checks`, where an empty list shows that no check has failed. A region at this stage has the storage status type `pending`, modeled as `BetaGoogleManagedProjectStorageRegionPending`.